A senior engineer who leads client accounts at an architecture and engineering practice was skeptical. An assistant that only answers the question typed into it, he said, is not the same as a colleague who knows the history between the firm and its clients. He wanted to know what an AI would actually draw on.

Introhive's listing in the Claude marketplace names three inputs behind the Introhive MCP Server, which gives Claude access to a firm's collective relationship network: live relationship scores, engagement trends and network paths. Introhive claims that, powered by these, "your agents move from answering questions to responding like they've been at your firm for years." That comparison to a long-tenured colleague is Introhive's own description of the outcome. The three data types give him something concrete to ask Introhive about when judging whether the claim holds for his practice.